Jonas maintains a Python web backend written with `async` and `await`. To call Claude through Google Cloud, he has been pushing each blocking call onto a worker thread by hand so that other requests keep moving.

The Anthropic Python SDK includes `AsyncAnthropicGoogleCloud`, the async version of the `AnthropicGoogleCloud` client. It is constructed with the same `project`, `location` and `workspace_id` arguments. A single reply uses `await client.messages.create(...)`, while streaming uses `async with` on `client.messages.stream(...)` and `async for` over `stream.text_stream`. Inside his async code, the thread handoff gives way to:

```python
from anthropic import AsyncAnthropicGoogleCloud

client = AsyncAnthropicGoogleCloud(
    project="your-gcp-project", location="us-central1", workspace_id="wrkspc_..."
)

message = await client.messages.create(
    model="claude-haiku-5-5",
    max_tokens=1024,
    messages=[{"role": "user", "content": "Hello!"}],
)

async with client.messages.stream(
    model="claude-haiku-5-5",
    max_tokens=1024,
    messages=[{"role": "user", "content": "Hello!"}],
) as stream:
    async for text in stream.text_stream:
        print(text, end="", flush=True)
```